**Troubleshooting: plan mode didn't return after a Claude Code resume**

You ended a Claude Code session in plan mode, resumed it from the command line or with the `/resume` command, and found a different permission mode. Besides the rules of the resume path itself, such as `--fork-session` on the command line, two causes are worth checking. First, look for a deny rule that takes away the `ExitPlanMode` tool. Second, see whether the `permissions.denyInsteadOfPrompting` setting is turned on.